The Zoom plugin's "Send Raw Data (Virtual Camera & Microphone)" guide for the Zoom Meeting SDK on Windows lists manual RGB-to-YUV formulas next to its OpenCV conversion. Each of the three output values, Y, U and V, is a weighted sum of the red (R), green (G) and blue (B) values. U and V each add an offset of 128, while Y has no offset. The guide writes them as C++ comments:

```cpp
// Y = 0.299*R + 0.587*G + 0.114*B
// U = -0.169*R - 0.331*G + 0.500*B + 128
// V = 0.500*R - 0.419*G - 0.081*B + 128
```